A hackathon entry at a music-gear retailer, a browser widget that recommends guitar pedals, fails the moment it uses the company's Claude API organization. The same request works when sent from a server, while the browser reports a cross-origin error. The developer starts rewriting the front-end request code.

The cause lies elsewhere: the retailer's organization has a zero data retention (ZDR) arrangement with Anthropic. The Claude API rejects cross-origin (CORS) requests from such organizations, so they cannot call it directly from a browser.

The fix is a change of route. The developer adds an endpoint on the retailer's own back end. The widget sends the shopper's question there, the back end calls the Claude API at `api.anthropic.com`, and the answer is passed back to the page.